Two things together let someone impersonate the proxy of a Claude Enterprise MCP tunnel: a connect token for the tunnel, and a certificate for the tunnel domain (such as `abc123.tunnel.anthropic.com`) issued by your certificate authority (CA). For that reason, use the CA for the tunnel and nothing else when you set up certificates with the "Your own server certificate" option.